Investigating, troubleshooting and understanding payment operations is the stated purpose of one plugin in the Claude marketplace on claude.com. That plugin is Checkout.com, which its marketplace page also refers to as the Checkout.com MCP. Anyone who wants it in Claude follows the link labeled "Add to Claude" on that page, and the link opens in a new tab.